**`message_delta` in a paused Resumable Messages stream**

`message_delta` is the event that carries the resumption token when a Claude API stream pauses under the Resumable Messages beta. In this paused stream, it follows `content_block_stop` and precedes `message_stop`:

```sse
event: content_block_stop
data: {"type": "content_block_stop", "index": 1, "incomplete": true}

event: message_delta
data: {"type": "message_delta", "delta": {"stop_reason": "max_tokens", "stop_sequence": null, "stop_details": {"type": "max_tokens", "resumption": {"type": "available", "token": "Er0BCkYIBxgC..."}}}, "usage": {"output_tokens": 32768}}

event: message_stop
data: {"type": "message_stop"}
```

The token sits inside `delta`, under `stop_details` and then `resumption`.